**Q: My terminal reads Claude Code's OSC 7501 status. I believe a session gets reported as done while background jobs are still going. Is that how it works?**

That changed in Claude Code 2.1.326. The release improved the reports Claude Code sends under the Program Status Protocol (OSC 7501). Background commands, monitors and MCP tasks are now listed in those reports, and a session that is waiting on any of them shows as working instead of done. On 2.1.326 or later, a session still waiting on a background command will not be marked finished.